The `pre-meeting` skill in Anthropic's Claude for Financial Advisors plugin tells Claude to "take the advisor's grain literally," meaning the level of detail the advisor names sets the subject of the prep. A whole household and a single account are both valid subjects. "The Harrington IRA" means that account, and "the Harringtons" means the household. Claude should not silently widen a named account to its household, and it should not narrow a household to one account.